Priya is adding a browser hand-off to her company's Model Context Protocol (MCP) client and has found an old design proposal that describes one. She wants to know whether she can build straight from it.

What she found is SEP-1036, "URL Mode Elicitation for secure out-of-band interactions", a Standards Track MCP proposal that Nate Barbettini and Wils Dawson created on 2025-07-22. Its status is Final, and it is preserved as a historical record of the design as it was accepted. Changes made to the protocol after finalization do not appear in it. Priya can read SEP-1036 to understand why MCP servers send users to a URL for sensitive steps, but she should take the requirements for her implementation from the current MCP specification and its changelog, which are authoritative.